# Telemetry destinations in the Claude API

An organization on the Claude API can export OpenTelemetry spans to its own collector by registering a telemetry destination. A destination belongs to the organization and combines four things: an OTLP/HTTP endpoint, the request headers that accompany every delivery, a choice of what the exported spans contain, and the set of workspaces it covers.

Registration happens through `POST /v1/organizations/telemetry_destinations`, which answers with a `TelemetryDestination` object. Its `type` is `"telemetry_destination"`, and its unique `id` has the form `tdst_...`. The remaining fields are `created_at`, `updated_at`, `delivery_health`, `display_name`, `endpoint_url`, `header_names`, `state`, `traces` and `workspaces`. If no name was given, `display_name` is null.

## Headers are write-only

The object reveals which headers are registered but not what they hold. The `header_names` array lists names such as `authorization`, and the API never returns the values.

## Coverage

The `workspaces` field has one of three types:

- `all` has no list. It covers every workspace of the organization, including the default workspace, archived workspaces and workspaces created later.
- `include` covers the workspaces on the destination's list and no others.
- `exclude` covers every workspace except those on the list. A workspace created later is covered until someone adds it to the list.

Coverage isn't exclusive. The spans of a workspace go to every enabled destination that covers it. If one enabled destination has type `all` and another enabled destination lists the same workspace under `include`, both collectors receive that workspace's spans.